A product team may want Claude traces associated with the users of its application. The partner described for that purpose is Mixpanel, which receives Claude OpenTelemetry traces tied to users. Where the team wants an all-in-one platform for building products, the corresponding partner is PostHog. Traces for either destination come from the Claude API or the Anthropic SDK, and platforms beyond these two also qualify if they accept the OpenTelemetry Protocol (OTLP).